**Reorganizing a memory store from past sessions with the Claude API**

To get a reorganized version of a memory store, based on what happened in earlier sessions, the Claude API offers an asynchronous job. The job takes in the memory store and the session transcripts and writes the reorganized contents, while your code polls the object that was returned when the job began. This job is called a dream, and the beta endpoint that creates one is Create a Dream, `POST /v1/dreams`.

```bash
curl https://api.anthropic.com/v1/dreams \
    -H 'Content-Type: application/json' \
    -H 'anthropic-version: 2026-10-21' \
    -H 'anthropic-beta: dreaming-2026-04-21' \
    -H "Authorization: Bearer $ANTHROPIC_API_KEY" \
    -d '{
          "inputs": [
            {"type": "memory_store", "memory_store_id": "memstore_..."},
            {"type": "sessions", "session_ids": ["sesn_..."]}
          ],
          "model": "YOUR_MODEL_ID"
        }'
```

The IDs and `YOUR_MODEL_ID` are placeholders.